A recording studio's engineer mixes on an enormous monitor and is building an agent that renames tracks and exports stems in the audio editor. Before wiring it up, she needs to know how large the screen captures sent to the model can be.

The feature involved is computer use, through which Claude Sonnet 5 operates an interface. It is supported as the `computer_toolset_20260801` toolset or the `computer_20251124` tool version. The capability is not tied to one image size. It works across resolutions, and its ceiling on Claude Sonnet 5 is 2576px / 3.75MP, so her captures should stay within that maximum.

The ceiling is not necessarily the best choice. Anthropic's internal computer use testing shows that images sent at 1080p give a good balance of performance and cost, and her own tests should decide the final size.